TTFT, or time to first token, is the time a language model needs to generate the first token (unit of text) of its output once it has a prompt. The metric is an important indicator of responsiveness. For developers building with Claude, it is particularly relevant to interactive applications, chatbots, and real-time systems, where users expect quick initial feedback.